**After a refusal we fall back to a second Claude model, then go back to our primary model on the next turn. It keeps declining. Is there a cheaper pattern?**

Stay on the fallback model. Once a refused request has been answered by another model, send the later turns of that conversation to the model that answered. Doing so skips an attempt on the first model that is likely to be declined again. That can matter for spend on Claude Platform, because a billed refusal and the retry are separate charges that add together. The trade-off is that you give up the first model for those turns of the conversation.